A crossword-publishing company lists every one of its Claude API keys in a report filter, assuming that this captures everything. The total still falls short of the unfiltered figure.

Some usage has no key. In the Usage and Cost Analytics API on Claude Platform (beta), `api_key_id` is `null` for:

- requests made from the Claude Console
- requests made with a Workload Identity Federation token (a short-lived token used in place of a key)
- Claude Code usage after a sign-in without an API key
- Claude Managed Agents usage attributed to an Anthropic-managed service account

An `api_key_ids[]` filter includes this keyless usage when you add an empty entry:

```text
api_key_ids[]=apikey_01Rj2N8SVvo6BePZj99NhmiT&api_key_ids[]=
```

Send `anthropic-beta: analytics-usage-cost-2026-08-24` and `anthropic-version` with the request. Filtering by key works only for Claude Console organizations.